**Linear, Notion and Sentry as managed MCP servers in Claude Desktop**

Linear, Notion and Sentry each run a remote MCP server that an administrator can add for Claude Desktop users under **Managed MCP servers** on the **Connectors** page of the Enterprise Admin Console. The URLs are `https://mcp.linear.app/mcp` for Linear, `https://mcp.notion.com/mcp` for Notion and `https://mcp.sentry.dev/mcp` for Sentry. For each one, the administrator picks **Add → Blank**, selects the **Streamable HTTP** transport, enters the URL and sets **OAuth** to **Auto-register (dynamic client registration)**. None of the three providers needs anything registered on its side.